A solutions architect preparing a talk wants to cite a recorded experiment as showing a whole multi-agent support system collapsed into one agent. The recorded run in Anthropic's `anthropics/single-agent-loop-kit` repository, under `examples/support-desk/example-run/`, does not support that claim, and its README says so.

The 2026-10-08 run made only one change: the returns fold, which folded the returns subagent into the main agent. The other items on the audit plan's worklist were not run. Neither was `single_loop/`, the example's end state in which the same agent is written as a single loop. One further change, calling the `diagnostics` subagent as a tool, was run later on its own and is recorded in `as-tool/`. In his talk he can describe the run as a baseline compared with one fold, but it gives him no measurements for the remaining worklist items or for the single-loop version.